**τ²-bench: a case where programmatic tool calling did not help**

τ²-bench covers airline, retail and telecom domains, and each of its turns makes one or two sequential tool calls. Anthropic's internal evaluations on a production Claude model ran it with programmatic tool calling, the Claude API feature in which Claude invokes tools from code (code execution version `code_execution_20260120` or later). Scores stayed the same and cost rose by roughly 8 percent. The result illustrates a general limit: sequential single-call workflows do not benefit from the feature.